After an accessibility audit, an engineering manager named Ruth faces a long list of findings that someone has to turn into tracked work, and her team already has a larger body of tickets open for such repairs. The accessibility-review skill in the Design plugin, from Anthropic's knowledge-work-plugins repository, addresses this when a project tracker connector is connected. The skill writes that connector as the placeholder `~~project tracker`.

In that case the skill gives Claude two instructions. The first is to create a ticket for each accessibility finding, including its severity and its WCAG criterion, the numbered rule from the WCAG 2.1 AA quick reference such as 2.1.1 for keyboard access. The second is to link findings to existing accessibility remediation epics. For Ruth, each finding gets its own ticket and connects to the epic her team already has. Both steps depend on the tracker being connected.